To reach any advanced video helper in the Zoom Meeting SDK, an app makes two calls: one to get the video controller and one to get the helper from it. Remote camera control needs an `IMeetingCameraHelper`, which comes from `GetMeetingCameraHelper(userid)`. Gallery ordering needs an `ISetVideoOrderHelper` from `GetSetVideoOrderHelper()`, and local camera control needs an `ICameraController` from `GetMyCameraController()`. All three getters belong to `IMeetingVideoController`, which the meeting service, `IMeetingService`, hands out through `GetMeetingVideoController()`. The examples in the Zoom plugin's `video-advanced.md` guide begin with that first call and a null check:

```cpp
IMeetingVideoController* videoCtrl = meetingService->GetMeetingVideoController();
if (!videoCtrl) return;
```